**Registering a self-hosted runner under a name other than its hostname**

By default, a Claude Code self-hosted runner registered with its hostname as the label. Anyone who wanted a different label got two ways to set one in release 2.1.248, dated August 27, 2026. The first was the environment variable `SELF_HOSTED_RUNNER_CLIENT_LABEL`, and the second was the `--client-label <label>` flag on `claude self-hosted-runner`.

```bash
SELF_HOSTED_RUNNER_CLIENT_LABEL=<label> claude self-hosted-runner
```